# FAQ: reading and correcting the MCP Extension Support Matrix

**What does the matrix tell me?**
It shows which Model Context Protocol (MCP) clients support each official extension. Clients are the rows and extensions are the columns.

**Which extensions does it cover?**
There are six: Events, Tasks, Skills over MCP, Enterprise-Managed Authorization, OAuth Client Credentials and MCP Apps.

**An Events cell says "Poll, webhook". What does that mean?**
The Events extension (`io.modelcontextprotocol/events`) can deliver subscribed upstream events by poll, push or webhook. A cell that names modes restricts the client to those modes, while a check mark means all three are supported.

**How does that play out for agent frameworks?**
Take three entries among the frameworks and SDKs. fast-agent supports poll and push, which rules out webhook. mcp-use supports poll and webhook, which rules out push. Eve supports webhook alone. A developer whose server only pushes events could pick fast-agent from these three, and one whose server only sends webhooks could pick mcp-use or Eve.

**Do those implementations follow the final Events specification?**
Most of them predate SEP-3415 reaching Final and track the draft specification.

**Who keeps the matrix current?**
The community maintains it.

**I found a wrong entry, or my client gained support. What do I do?**
Submit a pull request to the `modelcontextprotocol/modelcontextprotocol` repository on GitHub. The same route handles corrections, additions and updates.